**What happens to my running background work if the Claude API is overloaded for several minutes in the middle of an async tool loop?**

With Anthropic's Python example, the work gets stopped. The client is created as `anthropic.Anthropic(max_retries=10)`, up from the SDK default of 2. Those 10 retries usually take under a minute, or longer if the API says how long to wait. If the last one also fails, or the SDK doesn't retry that error, the loop ends and its cleanup code stops the running work.

For work that must survive a longer disruption, catch overload and connection errors yourself. While calls are still running, send the Messages API request again, with a delay between attempts and a limit on them.